The employment-legal cold-start interview, the setup skill of a plugin in the anthropics/claude-for-legal repository, can be paused and resumed. A user says "pause" (or "stop", or "let me come back to this") to save progress, and later resumes by running:

```
/employment-legal:cold-start-interview
```

When setup finds a paused configuration, the skill tells Claude to greet the user, offer to pick up where they left off or start over, and not re-ask questions already answered.